**I imported everything from `com.anthropic.models.messages`. Is that the right package for registering a class as a tool?**

Only for `Model`. In the Anthropic Java SDK, class-based tool calling uses the beta types, so `MessageCreateParams`, `BetaMessage`, `BetaToolUseBlock` and their companions come from `com.anthropic.models.beta.messages`, while `Model` stays in `com.anthropic.models.messages`. The request goes through the beta client path as well:

```java
import com.anthropic.client.AnthropicClient;
import com.anthropic.client.okhttp.AnthropicOkHttpClient;
import com.anthropic.models.beta.messages.*;
import com.anthropic.models.messages.Model;

AnthropicClient client = AnthropicOkHttpClient.fromEnv();

MessageCreateParams.Builder createParamsBuilder = MessageCreateParams.builder()
    .model(Model.CLAUDE_OPUS_5_6)
    .maxTokens(2048)
    .addTool(GetWeather.class)
    .addUserMessage("What's the temperature in New York?");

BetaMessage response = client.beta().messages().create(createParamsBuilder.build());
```

`GetWeather` is your own tool class, whose fields define the tool's parameters. Both packages contain a class named `MessageCreateParams`, so confirm that your import is the beta one. The call returns a `BetaMessage`.